`body_length` on Claude Code's `claude_code.api_request_body` OpenTelemetry event gives the length of the request body before any truncation. Its unit depends on how `OTEL_LOG_RAW_API_BODIES` is set. In file mode, `OTEL_LOG_RAW_API_BODIES=file:<dir>`, it counts UTF-8 bytes. In inline mode, `OTEL_LOG_RAW_API_BODIES=1`, it counts UTF-16 code units, and it reports the full length even when the inline `body` attribute was truncated.